The coexistence check for Agent Skills measures whether adding a Skill degrades the other Skills available to Claude. A typical failure is a new Skill with a description so broad that it steals triggers from existing ones, where a trigger is the activation of a Skill by a query. Two responses resolve coexistence conflicts: consolidate the Skills that overlap, or narrow their descriptions.